`ANTHROPIC_ENVIRONMENT_KEY` is the environment service key in a self-hosted sandbox for Claude Managed Agents (beta). It authorizes a worker to poll the environment's work queue and submit results back to sessions. Anthropic is able to detect anomalous usage patterns, but it has no way of knowing that this key has been compromised. When you suspect the key has leaked, the response is yours to carry out: revoke it and generate a replacement immediately.